A frontend developer works in a very large repository, and the suggestions that appear while he types a file path feel sluggish. In VS Code he also changes the permission level by hand each time he opens a fresh chat with his coding assistant.

Claude Code 2.0.34 contained exactly two changes, and they match these complaints. File path suggestion performance was improved with a native Rust-based fuzzy finder, the component that matches loosely typed text against file paths. Updating to 2.0.34 or later brings that improvement.

The other change is in the Claude Code extension for VS Code, which gained a setting to configure the initial permission mode for new conversations. He can pick the mode once in that setting, and new conversations start in it.